# Lab Exercise: Two cURL Calls into the Claude Compliance API Directory

In this exercise you list the organizations that a Compliance Access Key covers and then list the users of one of them. The Compliance Access Key (`sk-ant-api01-...`) is the credential for these endpoints. Give it two scopes at creation: `read:compliance_org_data`, which step 1 needs, and `read:compliance_user_data`, which step 2 needs.

**Step 1. List organizations.**

```bash
curl --fail-with-body -sS \
  "https://api.anthropic.com/v1/compliance/organizations" \
  -H "x-api-key: $ANTHROPIC_COMPLIANCE_ACCESS_KEY" \
  -H "anthropic-version: 2026-10-21"
```

Check that the body has `data`, `has_more`, and `next_page`, and that each record in `data` carries `uuid`, `name`, `created_at`, and `organization_type`. Records run from the earliest `created_at` to the latest. If your key covers the parent organization, you do not need a key per child: it returns data from all linked organizations below the parent.

**Step 2. List users.** Copy one `uuid` into the path, where it fills the `{org_uuid}` parameter.

```bash
curl --fail-with-body -sS -G \
  "https://api.anthropic.com/v1/compliance/organizations/91012d09-e48b-438e-a489-1bebfd8fa6f9/users" \
  -H "x-api-key: $ANTHROPIC_COMPLIANCE_ACCESS_KEY" \
  -H "anthropic-version: 2026-10-21" \
  --data-urlencode "limit=500"
```

Every user record shows `id`, `full_name`, `email`, `organization_role`, and `created_at`. The order follows the date each person joined the organization, earliest first.

**Check your understanding.** Suppose step 1 succeeds and step 2 answers 403 Forbidden with the same key. The likely cause is a key that holds only `read:compliance_org_data`. The user, user-preference, and group-member endpoints require `read:compliance_user_data` instead, so a key meant for directory enumeration should be created with both scopes.